**Protocol errors in MCP Multi Round-Trip Requests**

Protocol errors in the Multi Round-Trip Requests (MRTR) pattern of the Model Context Protocol (MCP) cover malformed JSON, an invalid schema, and internal server errors. MRTR, introduced in specification version 2026-07-28, lets a server ask the client for more input and finish the work when the client retries. If one of these protocol errors occurs, the server SHOULD return a JSON-RPC error response, and that response should carry an appropriate error code along with a message.